Once Claude has requested a tool through the Go SDK's beta tool runner, changing the request settings comes too late to stop that call. The change applies to subsequent requests to the Claude API and leaves the pending call untouched. The field with this forward-only effect is `runner.Params` on `BetaToolRunner`. Blocking the pending call requires a gate in the handler, the Go function that carries out the tool's work.